A `404` from `POST /v1/organizations/apps/project_tag_keys/{project_tag_key_id}/values`, the Claude Admin API's Add Project Tag Value endpoint, can have two causes tied to the beta. One is that the calling organization lacks access to project tags, which are offered in beta to eligible Claude Enterprise organizations. The other is a missing beta header. Callers using an SDK or the `ant` CLI get that header sent for them, while a hand-written HTTP request has to include it every time: `anthropic-beta: ce-project-tags-2026-10-09`.